During a code review, imagine spotting a Terraform `source` line whose name resembles Anthropic's but doesn't match exactly. That change should be rejected. A provider gets to run using the user's own credentials, so an imitation would hold the same access. The check is a simple comparison against a single value: Anthropic's official provider, which is in beta, is `anthropics/anthropic` and nothing else.